**`otelHeadersHelper` failure warning in Claude Code**

`otelHeadersHelper` is a helper that can be configured for Claude Code's telemetry export. Claude Code 2.1.275, released September 17, 2026, added a warning at startup for the case where a configured `otelHeadersHelper` fails. The stated purpose was to get sessions noticed that would otherwise export no telemetry without saying so. The warning concerned only setups in which this helper is configured.